An IT architect, Deng, has three systems that Claude should reach from Slack and can't tell which Claude Tag setup belongs to which. One is an orders API protected by the company's own OAuth 2.0 server. Another is a small in-house service with its own request checks. The third is Salesforce.

Each calls for a different choice:

- **Orders API:** use an authorization server connection, labeled **Authorization server** in the console. It fits when you run an authorization server that issues tokens for your APIs, and Claude trades its short-lived identity token for one of them.
- **In-house service:** connect a gateway, the right option when your own service will verify Claude's identity token on every request.
- **Salesforce:** use the OAuth 2.0 JWT bearer credential type, meant for a vendor API that gave you a private key to sign assertions with.

Deng's deciding question is who issues or checks the credential.